**Which tool actually saves TRES plugin feedback, and what gets passed to it?**

Step 5 of the `tres-request-skill-update` skill, in the TRES Finance plugin for Claude Code, has Claude call the TRES MCP tool `save_ai_conversation_feedback` with six arguments: `headline`, `description`, `conversation`, `tags`, `agent_name` and `agent_email`. The last two identify the submitter and come from git config, which Claude reads earlier in the flow with this command:

```bash
git config user.name && git config user.email
```

The first line of output becomes `agent_name` and the second becomes `agent_email`. If git config is unavailable, Claude uses the system username for `agent_name` and leaves `agent_email` empty.